**Why an Enterprise organization may be unable to use other HTTP methods**

Every method besides `GET` and `DELETE` is off limits to certain Claude Enterprise organizations when they call the Claude Tag API (beta), which changes and audits how Claude behaves in Slack channels and workspaces. The cause lies in how the organization is configured: it has what is called a restricted compliance configuration. A named example of such a configuration is zero data retention.